A line cook who plans to apply for a car loan in the spring wants a clearer sense of where his credit stands. He already uses Claude and wonders whether something he can add to it covers this subject.

The Claude marketplace lists a plugin called Intuit Credit Karma at claude.com/marketplace/plugins/intuit-credit-karma. Its listing sums up what it offers in one line, "Credit score factors & insights", and states that "Credit Karma helps you understand your credit health." That purpose matches the cook's question, since he wants to understand his credit and what shapes his score.

To get it, he opens the Intuit Credit Karma listing page and selects "Add to Claude", a link that opens in a new tab.